Among the ways to call Claude, Claude Models on Google Cloud (Anthropic managed) is the one that pairs Anthropic's operation of the API with Google's account systems. Requests go through a Google Cloud project and authenticate with Google credentials. Google Cloud IAM, Google's access control system, decides who may use it, and charges are billed through Google Cloud Marketplace. It is a different offering from Claude on Vertex AI, which Google operates.